`client.beta.sessions.events.send` can allow each pending tool call in a Claude Managed Agents (beta) session by posting `user.tool_confirmation` events. This Python SDK loop belongs inside the event loop of a tool confirmation handler and covers every ID in `stop_reason.event_ids`, with `stop` holding the stop reason. Use it only when the session has no custom tools and doesn't run in a self-hosted sandbox.

```python
for event_id in stop.event_ids:
    client.beta.sessions.events.send(
        session.id,
        events=[
            {
                "type": "user.tool_confirmation",
                "tool_use_id": event_id,
                "result": "allow",
            }
        ],
    )
```